The canva-design-review skill reviews a Canva design and gives feedback that is specific, prioritized and actionable. It is included in Canva Design Skills - Automations.app, a plugin in the Claude marketplace. Automations.app made the plugin, which provides twelve independent Canva design workflows for briefs, brand kits, social assets, ads, presentations, templates, accessibility and export.